Impel's customer-facing reps needed 3 to 6 months, sometimes more, to get comfortable with a new product before the automotive AI company built its Claude-based roleplay agent. During that time they pulled solutions engineers and sales leaders into conversations they could not yet carry. Anthropic's case study reports that small-group roleplay with colleagues felt inauthentic and that practicing on live dealers risked real relationships. Britt DeJohn, SVP of Operations at Impel, said, "People only really learn when they go and do the thing."